**`query()` and `canUseTool` run on the server**

`query()` in the TypeScript Claude Agent SDK starts an agent run, and `canUseTool` is the callback through which an application can intercept a tool call such as `AskUserQuestion`. Both execute on the server, because the SDK spawns the Claude CLI as a subprocess. A browser interface therefore needs a transport to reach them. The AskUserQuestion HTML previews demo in `anthropics/claude-agent-sdk-demos` uses WebSocket for this: a Node.js server built on the `ws` library carries prompts, questions and answers between the SDK and a React client.